A TypeScript team running a course-catalog scraper wants one log line per browser call. They aren't sure how to type the wrapper or where its types live.

In the browser toolset of the Anthropic TypeScript SDK (beta), the wrapper is an override of `execute`, and its types come from two paths. `MyBrowser` is the team's driver class and `log` is their logger:

```typescript
import type { BetaToolsetCallContext } from "@anthropic-ai/sdk/helpers/beta/toolsets";
import type {
  BetaBrowserMemberInput,
  BetaBrowserMemberName
} from "@anthropic-ai/sdk/resources/beta";

class TracedBrowser extends MyBrowser {
  protected override async execute(
    ctx: BetaToolsetCallContext,
    name: BetaBrowserMemberName,
    input: BetaBrowserMemberInput
  ) {
    const result = await super.execute(ctx, name, input);
    log.info(`${ctx.toolUse?.id ?? "-"} ${name}`);
    return result;
  }
}
```

The context type is a helper, while the name and input types are resources. Await the parent's call, and read the call ID with `ctx.toolUse?.id`. Since the override has Claude offered every default-on member (tool), switch off unserved ones with `configs`.